**Can I use `@beta_tool` and still execute the tool myself?**

*I like the decorator in the Anthropic Python SDK, but I assumed it locks me into the automatic loop. I already have my own dispatch code and want to keep it.*

You aren't locked in. A function decorated with `@beta_tool` can be used in two ways. To implement calling the tool yourself, pass the function in `tools` to `client.beta.messages.create()`, where `client` is your SDK client:

```python
from anthropic import beta_tool

@beta_tool
def sum(left: int, right: int) -> str:
    """Adds two integers together."""
    return str(left + right)

message = client.beta.messages.create(
    tools=[sum],
    max_tokens=1024,
    model="claude-sonnet-5-6",
    messages=[{"role": "user", "content": "What is 2 + 2?"}],
)
```

The other route is the tool runner, `client.beta.messages.tool_runner()`, which calls `@beta_tool` functions automatically. Choose `create()` when your own code should do the calling, and the runner when the SDK should.